**What actually works for getting Claude Opus 4.8 out of its cream-and-serif design habit?**

Two approaches are reliable.

1. **Spell out a concrete alternative.** Claude Opus 4.8 follows explicit specs precisely, so a brief that names the colors, typography and layout you want replaces the default look.
2. **Ask for options before any building starts.** Have the model propose several directions, let the user choose one, and then have it implement only that choice. This breaks the default and also puts the user in control of the result.

The first suits a team that already has a design in mind, and the second suits cases where the look is still open. Generic requests like "make it clean and minimal" are weaker, because they tend to produce another fixed palette.